# Troubleshooting Get Messages Usage Report responses

These entries cover `GET /v1/organizations/usage_report/messages`, the legacy Usage and Cost API endpoint for Messages API usage. New integrations should use `GET /v1/organizations/analytics/usage` instead.

**`model`, `speed` and similar fields are `null`.** Each usage item has nine dimension fields: `account_id`, `api_key_id`, `context_window`, `inference_geo`, `model`, `service_account_id`, `service_tier`, `speed` and `workspace_id`. A dimension is `null` unless the request groups by it with `group_by[]`. Grouped fields hold values such as `"claude-opus-5-5"` for `model`, `"0-200k"` for `context_window`, `"global"` for `inference_geo`, and `"standard"` for `service_tier` or `speed`. Some stay `null` even when grouped: `workspace_id` for the default workspace, `api_key_id` when no API key was used, and `account_id` or `service_account_id` when no such account made the request.

**An exported ID has lost its column name.** The prefix is a clue. In the documented sample response, a user account ID begins with `user_`, an API key ID with `apikey_`, a service account ID with `svac_` and a workspace ID with `wrkspc_`.

**Bucket boundaries differ from the requested time.** Buckets snap to the start of the minute, hour or day in UTC. A daily bucket therefore has a `starting_at` like `2025-08-01T00:00:00Z` and an `ending_at` like `2025-08-02T00:00:00Z`, with its usage in `results`.

**The report stops early.** Look for `"has_more": true`. The `next_page` field then holds an opaque cursor such as `page_MjAyNS0wNS0xNFQwMDowMDowMFo=`. Send it as the `page` query parameter to get the following buckets.